# When the same Claude Tag request stalls twice

Sometimes a request hangs in a Slack thread, someone sends `@Claude !restart` to swap the stuck session for a fresh one, and the identical request hangs on the new session too. At that point the problem should go to Anthropic for investigation. The way to raise it in Claude Tag is to send feedback from the thread where the stall happened.